**`cost-optimize`: a separate command from `hillclimb`**

`cost-optimize` sits beside `hillclimb` in the Claude API skill as a command of its own. During Anthropic's work on the tau2-bench retail agent benchmark, it produced the prompt caching configuration: a breakpoint on the system prompt plus one on the latest message. The public harness needed this because, as shipped, it sends the whole conversation uncached every turn. Both `hillclimb` configuration searches that followed ran with that caching on.